A facilities engineer compares the daily report's floor map with her own drawing. A round machine appears as a box, and an L-shaped cell appears as a plain rectangle. She asks whether the plan was misread.

This is how the floor schematic in the `daily-production-report` skill (Claude for Manufacturing plugin) is meant to look. Machines are always drawn as boxes, whatever their real shape, and their positions stay approximate. A zone that is not a rectangle is drawn from its outline points when the saved layout holds them. When the layout has no such points, the zone is drawn as its bounding box, the rectangle that encloses it, which explains her L-shaped cell.

The schematic is approximate by design, and one line on it says that positions are schematic, not to scale. Its job is to put each machine's numbers roughly where the machine stands.